Customer emails flow through a helpdesk triage agent, which copies pieces of them into tickets that it posts to a ticketing service. The service's key is stored in a Claude Managed Agents vault as an `environment_variable` credential: the sandbox has a placeholder, and the secret is swapped in at egress. The developer wants the smallest possible set of places where that swap can occur.

Header-only substitution fits. It is set with `injection_location` inside the credential's `auth` object when the credential is created:

```json
"injection_location": { "header": true }
```

On create, the omitted `body` field defaults to `false`. Most services read an API key from a request header, so this narrower configuration usually covers the need. The body is the broader exposure surface because request bodies are often assembled from content the agent is working with, as the ticket text is here. Body substitution is needed when a service reads its key from a form or JSON field.